**Settings on the Permissions tab are all just toggles, right? Our change-review form asks for a rollback plan, and for removing the deprecated billing scope I wrote "re-enable it."**

That rollback plan won't work. For a Linked billing OAuth app (Linked billing is a beta feature of Claude Platform OAuth), removing `org:billing_attribution` on the **Permissions** tab in the Claude Console is final, and the app can't get the scope back. Record the change as irreversible. Removal also isn't among the steps for giving customers on that scope their own tokens. Those steps are to turn on `billing:attribution` and **Offline access**, make sure the app has a default workspace, and have each customer approve again with `billing:attribution offline_access`.